**Q: Why have a separate summarizing skill at all? If diligence has already produced the findings, can't I just forward them to the deal lead?**

The deal-team-summary skill in Anthropic's corporate-legal plugin (repository anthropics/claude-for-legal) answers this in its statement of purpose: "The deal lead doesn't read 200 findings." According to the skill, what a deal lead does read comes down to three things: what's material, what changed since the last brief, and what needs a decision. The skill exists to compress the diligence output to the right level for the reader. That level varies by audience. A board member or exec sponsor sees only the top few material issues, while the working team receives every finding in full.